**Seeing who belongs to an RBAC Group in the Claude API**

To see which members an RBAC Group has, a caller of the Claude API sends a GET request to that group's members path, putting the group's ID in place of the `{rbac_group_id}` placeholder:

```
GET /v1/organizations/rbac_groups/{rbac_group_id}/members
```

The path begins with `/v1/organizations`, which places the call among the API's organization endpoints. Its name is List RBAC Group Members.